# How the Full Workflow of the Clinical Trial Protocol Skill Runs

The clinical-trial-protocol-skill, in the anthropics/life-sciences GitHub repository, generates clinical trial protocols for medical devices or drugs. Its Full Protocol mode follows a procedure called the Full Workflow Logic, which is built on two kinds of file. Waypoints are saved results in the `waypoints/` directory. Subskills are markdown instruction files, one per step, in the `references/` directory.

The workflow opens with a check for `waypoints/intervention_metadata.json`. When that file is present, the skill loads it, examines the `completed_steps` array and picks up at the next incomplete step. When it is absent, work begins at Step 0.

Six steps, numbered 0 through 5, then run in order. A step that the metadata already records as finished is skipped with the message "✓ Step [X] already complete". The user is kept informed with "Progress: [X/6] steps complete" and an estimate of the remaining time.

Each step has its own subskill file:

| Step | Subskill file | Coverage |
|---|---|---|
| 0 | `references/00-initialize-intervention.md` | Intervention information |
| 1 | `references/01-research-protocols.md` | Clinical research and FDA guidance |
| 2 | `references/02-protocol-foundation.md` | Sections 1-6 |
| 3 | `references/03-protocol-intervention.md` | Sections 7-8 |
| 4 | `references/04-protocol-operations.md` | Sections 9-12 |
| 5 | `references/05-concatenate-protocol.md` | Final concatenation |

Loading is on demand. The skill instructs Claude: "Do NOT read subskill files in advance. Only read them at the moment of execution." Once a step's turn comes, Claude is to read that step's file and carry out all of the instructions in it. A resumed run that starts at Step 3 therefore begins by reading `references/03-protocol-intervention.md`, and the files for Steps 4 and 5 stay unread until those steps execute.